# Pairing session: mapping a release form onto `plugins.create`

*Notes from two developers connecting an internal release form to the Plugins API, which is available to Claude Enterprise organizations, using the Python SDK.*

The draft form had seven inputs: name, display name, description, version, marketplace, release notes and files. We removed the first four. `POST /v1/organizations/plugins` takes the plugin's `name`, `display_name`, `description` and `manifest_version` from the uploaded files. Its `multipart/form-data` body has just `files[]`, an optional `marketplace_id` and optional `release_notes`.

We capped the notes box at 5,000 characters, the API's limit. Authors should know that the text shows in claude.ai's version history and is returned on the version.

The form accepts one archive, which keeps the call short:

```python
client = anthropic.Anthropic()

with open("dist/sales-toolkit.zip", "rb") as archive:
    plugin = client.organization.plugins.create(
        files=[archive],
        release_notes="First release",
        marketplace_id="marketplace_01Lp8uM5qS1yG6tV3aW4kQ7r",
    )

print(f"id: {plugin.id}")
```

One of us asked about accepting loose files later. That needs `(filename, file)` tuples, where `manifest` and `skill_md` are open file objects:

```python
files=[
    (".claude-plugin/plugin.json", manifest),
    ("skills/account-research/SKILL.md", skill_md),
]
```

Without the tuple, the SDK sends each file under its base name only, and the manifest's path disappears.

The last item was credentials. Our existing Enterprise Admin API key was chosen for the inventory page, which calls `GET /v1/organizations/plugins` and requires `read:plugins`. The form uses the same path with `POST`, and creating an organization-owned plugin requires `write:plugins`, so we must confirm that the form's key carries that scope.